Weighing a rebalance's benefits against its costs is treated as the advisor's judgment to state. The draft memo may include that explanation only as the advisor gave it during the conversation; if the advisor gave none, Claude is instructed to write "— advisor to complete". In Anthropic's Claude for Financial Advisors plugin, this rule governs the "Why benefits outweigh costs" line in part 4, Tax & Cost Considerations, of the Rebalance Rationale Memo template.